**Deploying an MCP server that wraps a cloud API**

When a Model Context Protocol (MCP) server fronts a cloud API, it helps if users face no install friction and one deployment covers everybody. It also helps if the server itself can manage redirects and store tokens, since that is what lets OAuth flows function correctly. For these reasons the `build-mcp-server` agent skill in the `mcp-server-dev` plugin defaults such servers to remote Streamable HTTP.